A backend developer at a podcast network wants her server to prove its identity to Zoom before it asks for transcripts, and she needs to know which secrets to configure. The partner-built Zoom plugin in Anthropic's knowledge-work-plugins GitHub repository answers this in the environment-variable reference of its scribe skill. Authentication uses a JWT (JSON Web Token, a signed token), and two variables are required for it.

`ZOOM_API_KEY` holds the Build-platform issuer key. Its value goes into the token's `iss` claim, the field that names the issuer. `ZOOM_API_SECRET` holds the Build-platform signing secret, which is used to generate the JWT with the `HS256` algorithm. She sets both, because the reference marks each one as required:

```bash
export ZOOM_API_KEY="your_build_platform_issuer_key"
export ZOOM_API_SECRET="your_build_platform_signing_secret"
```

The quoted strings above stand in for her real credentials and must be replaced.